**Q: Am I right that the speed-to-lead skill wants Claude to answer what the prospect asked before doing anything else, like proposing a meeting?**

A: Yes. In Anthropic's Small Business plugin, the speed-to-lead skill has one rule shared by all its replies to inbound leads: "answer the actual question first." The skill's reasoning is that everything else in the reply is secondary to proving that a real person read what the prospect wrote.

One of the skill's examples shows the order. A prospect named Dana asks whether the owner handles multi-building portfolios and what it costs. After the greeting, the reply says yes to the portfolio question and gives a straight answer on pricing. Only then does it offer times to walk the sites.